**Two vendors, one token name, possibly different revisions**

Felix is pairing his company's login system with a different vendor's token service for an internal AI tool server. Both vendors advertise the same kind of grant, and he assumes they mean an identical format.

That grant is the ID-JAG (Identity Assertion JWT Authorization Grant), used by the Model Context Protocol (MCP) Enterprise-Managed Authorization extension. The IETF OAuth working group defines it in `draft-ietf-oauth-identity-assertion-authz-grant`, and implementations track different revisions of that draft.

Janssen Project, for example, targets draft revision 04, with support since 2.2.0 that is off by default behind the `identity_assertion_authz_grant` feature flag. Keycloak's guide targets draft revision 01, and its accepting role is Experimental, present since 26.7.0 behind the `identity-assertion-jwt` feature flag. Felix needs to check each vendor's documentation for the revision it targets.